**Floors, Ceilings and Gaps: How Benchmarks for Claude Ticket Routing Are Shaped**

When Claude classifies support tickets and sends them to teams, each benchmark used to judge the system takes one of three shapes. Knowing the shape tells you which direction counts as good news.

A *floor* is a level to reach or exceed. Routing accuracy is one: it is the percentage of all tickets that land with the right team or person on the first try, and industry benchmarks often sit at 90–95 percent, although the figure can shift with the complexity of the support structure. Classification consistency is another floor. You feed the model a set of standardized inputs from time to time and look for similar tickets to be classified alike at a rate of 95 percent or higher.

A *ceiling* is a level to stay beneath. The rerouting rate, the share of tickets reassigned after their initial routing, should remain below 10 percent, and top-performing systems get it to 5 percent or less. The escalation rate, which counts how often tickets move up to a higher support tier, should be under 20 percent, with best-in-class systems at 10 percent or less. A low escalation rate is often a sign of accurate initial routing.

A *gap* compares groups of tickets with each other. For multilingual handling, accuracy is measured language by language, and non-primary languages should drop by no more than 5–10 percent. For bias mitigation, regular audits of routing decisions should find accuracy within 2–3 percent across all customer groups.

Gap criteria require the results to be broken out by language or by customer group, because one overall accuracy number cannot show them.